**`edit` refused, shell redirect worked. Bug?**

Question: Same file, same session. The `edit` tool wouldn't touch a file under `/mnt/memory/user-preferences/`, then a shell command appended to it without complaint. Store is attached `read_only`. Self-hosted Claude Managed Agents.

Answer: Both results are expected in this beta. For a memory store attached with `access: "read_only"`, the `write` and `edit` tools refuse to change files inside the store's directory. Changes made through `bash` are not blocked locally, so the append landed on the sandbox's copy. It goes no further than that, because the worker never uploads anything from a read-only store. To prevent the local change too, disable `bash` for that agent and give it no custom tools or MCP servers that write to the sandbox's filesystem.